The Concentriq LS plugin, which connects Claude to pathology images in Concentriq LS, respects the user's existing Concentriq permissions, according to its Claude marketplace listing. The listing words it this way: "It respects your existing Concentriq permissions, and Claude only works with images you already have access to." The images Claude can work with through the plugin are therefore limited to those the user's permissions already cover.